**How to fill in `token_endpoint_auth` for a Claude Managed Agents vault credential**

An `mcp_oauth` credential lets a Managed Agents agent authenticate to an MCP server using OAuth tokens kept in a vault, Anthropic's credential store. The vault keys it by the MCP server's URL, unlike environment-variable credentials, which are keyed by `secret_name`.

Begin by obtaining the initial access and refresh tokens yourself, following the MCP server's documentation. Then answer two questions about your OAuth client.

**Does it have a secret?** If not, it is a public client, and the value is `{ "type": "none" }`. If so, it is a confidential client and must supply `client_secret`.

**How does the token endpoint take that secret?** Choose `client_secret_basic` for HTTP Basic auth or `client_secret_post` for the request body.

The field sits in the `refresh` block beside `refresh_token`, `client_id` and `token_endpoint`. That block is optional, and its presence is what switches auto-refresh on: Anthropic sends the `refresh_token` grant to the `token_endpoint` you list. A complete credential for a confidential client that sends its secret in the body looks like this, with placeholder values:

```json
{
  "display_name": "Ticket server (support)",
  "auth": {
    "type": "mcp_oauth",
    "mcp_server_url": "<MCP server URL>",
    "access_token": "<current access token>",
    "expires_at": "2026-04-02T14:00:00Z",
    "refresh": {
      "refresh_token": "<refresh token>",
      "client_id": "<your OAuth client_id>",
      "token_endpoint": "<token endpoint URL>",
      "token_endpoint_auth": { "type": "client_secret_post", "client_secret": "..." }
    }
  }
}
```

Only `display_name` and `auth` appear at the top level. A real `mcp_server_url` looks like `https://mcp.notion.com/mcp`, and `expires_at` is the access token's expiry timestamp.